Reviewing pull requests that teammates had created from Claude Code web sessions, Sofia often had to ask in chat which session a change came from. She had a second annoyance in her own work: when Claude asked a multiple-choice question and none of the options fit, her long custom answer was awkward to compose in a small input field.

Claude Code 2.1.9 (January 16, 2026) addressed both. It added session URL attribution to commits and PRs created from web sessions, so those commits and pull requests carried the URL of their session.

The release also added external editor support in the "Other" input field of AskUserQuestion, the question dialog Claude presents. Pressing Ctrl+G in that field let Sofia write her answer in an external editor.